**Filling in a feature comparison table: data handling for adaptive thinking**

*I have columns for zero data retention, HIPAA and model coverage. What goes in the row for Claude's adaptive thinking?*

Adaptive thinking is the feature through which Claude determines, for each request, whether to think and for how long. Its row reads as follows:

- **Zero data retention (ZDR):** eligible, with restrictions that apply to Covered Models.
- **HIPAA readiness:** eligible.
- **Model coverage:** select models only.

Keep the Covered Models note in the ZDR cell, since a bare "eligible" would drop a real condition. The endpoint these data handling entries apply to is `/v1/messages`. For the coverage column, consider splitting by platform, because the lists differ: the Claude API supports 18 models, and Amazon Bedrock supports 11.